**Why can't I pass `--cli` and `--tui` together?**

*Got this from the MCP Inspector: `Specify at most one of --web, --cli, or --tui.` What's producing it?*

The launcher is. `npx @modelcontextprotocol/inspector` runs a binary named `mcp-inspector`, a thin launcher that is responsible for just two things. One is `-h`/`--help`. The other is the mode flag, which chooses the client: `--web`, `--cli` or `--tui`, with `--web` as the default when none is given. Only one mode is allowed per run, and supplying two triggers the error you saw. Remove one of them, for example:

```bash
npx @modelcontextprotocol/inspector --tui node path/to/server/index.js
```